A logistics startup prototyped its pallet-tracking assistant directly against the Claude API. After a merger, the new parent company wants everything hosted through Microsoft, and the lead engineer wonders whether the assistant can still pause to reason after each lookup.

It can. Thinking across tool calls, the pattern in Anthropic's tutorial "Build an agent that thinks across tool calls", lets Claude reason between one tool result and the next call. The feature is stable on Microsoft Foundry. It has the same stable status on each of these platforms:

- Claude API
- Amazon Bedrock, including bedrock-runtime
- Claude Platform on AWS
- Claude Models on Google Cloud (Anthropic managed)
- Claude Models on Google Cloud (Google managed)

The engineer should also confirm that the chosen model is on the feature's supported list, which includes claude-opus-5-6, the model in the tutorial's Python code.